**Extra hook events in the TypeScript Agent SDK**

`SessionStart`, `SessionEnd`, `TeammateIdle`, and `TaskCompleted` are hook events that the TypeScript version of the Claude Agent SDK supports beyond those of the Python version. The four are examples of the additional TypeScript events and not necessarily all of them. Other events, such as `PreToolUse`, work in both languages, but the TypeScript SDK covers a wider set of hook events overall.